**Q: I was told the hill-climb viewer only accepts its own folder layout, so I'd have to restructure my existing eval runs. True?**

No. The full report viewer in the claude-api skill, `build-report.mjs`, normally reads the standard `/claude-api hillclimb` flow directory, but a run directory of a different shape can be shown too. You write a small adapter, typically a few dozen lines, that translates your data into what the viewer expects, and you hand it directly to `render()`.

The adapter follows the schema in `shared/evals/report/SCHEMA.md`. It builds the transcript turns, computes performance figures from `usage` and declares your metrics. This route is a full-viewer feature, so it is not available through `build-report-lite.mjs`.